`user:write` and `user:write:admin`, two Zoom classic OAuth scopes, include many read APIs: Get a user, List users, Get user settings, Get user permissions, Get user summary and Get a user's token. They do not include every user read API, however. The Zoom plugin's classic scopes reference (anthropics/knowledge-work-plugins) omits Get a user presence status, Get meeting summary templates and Get Meeting Template detail from their lists and shows those three under `user:read` and `user:read:admin`.